The `agent` associated with a thread is not necessarily unique within a Claude Managed Agents (beta) multiagent session. The agent on the primary thread, which is the session-level event stream, can call several copies of the same subagent. Doing so creates multiple session threads, and all of them are associated with that one `agent`.